The 500-line guideline applies to the body of an Agent Skill's `SKILL.md` file, which should stay under that length for optimal performance. When the body nears 500 lines, the content should be split into separate files. `SKILL.md` then points to those files, for example `reference.md` or `examples.md`, and Claude loads them only when they are needed. Once `SKILL.md` itself is loaded, each of its tokens competes with conversation history and other context.